A history lecturer is redesigning her syllabus over the summer and wonders how AI should figure in it. Her teaching assistant, a final-year undergraduate, has a different worry: how to use AI responsibly for studying and for planning a career. They need two different courses, and Claude Academy has both.

"AI Fluency for educators" suits the lecturer. In 4 lessons and 1 quiz over 1.5 hours, it helps faculty, instructional designers and education leaders apply the 4D framework (Delegation, Description, Discernment, Diligence) to course design, learning materials and teaching practice. "AI Fluency for students" suits the assistant. It has 5 lessons and 1 quiz, takes 3 hours, and applies the same framework to learning, career planning and academic success. Each of them can look up the title at academy.claude.com/all.